**Five not-found errors among a deployment's pause reasons**

Five of the errors that can describe the failed run of a paused Claude Managed Agents deployment are not-found errors, named for an environment, a file, a session resource, a skill and a vault. The `anthropic_beta_deployments` data source in the beta Anthropic Terraform provider exposes them as separate read-only attributes that share the ending `_not_found_error`:

```
items.paused_reason.error.error.environment_not_found_error
items.paused_reason.error.error.file_not_found_error
items.paused_reason.error.error.session_resource_not_found_error
items.paused_reason.error.error.skill_not_found_error
items.paused_reason.error.error.vault_not_found_error
```